The owner of a plumbing company misses calls while she is under sinks, and she has heard that an AI could pick up the phone for her and call customers back. She already works in Claude and wonders whether such a thing can be set up from a chat window.

Synthflow is a service for this kind of need: it lets people build and operate AI voice agents, meaning automated agents that both make phone calls and take them. Its connector appears in the Claude marketplace under the tagline "Build and manage AI voice agents from chat." The listing, at claude.com/marketplace/plugins/synthflow-connector, has an "Add to Claude" link. The connector brings a Synthflow workspace into the assistant, so the owner can create and configure her phone agents from the conversation.